Six hours of deploy history is the first thing an agent gathers when it triages a latency or error-rate incident in Anthropic's "Ship Your First Managed Agent" workshop. The log is explicitly not the starting point; it comes into play later in the procedure. This rule is step one of the SRE team's runbook for the workshop's fictional e-commerce stack, packaged as the `incident-triage-runbook` skill in the GitHub repository anthropics/cwc-workshops.